For the rest of a conversation that has been ruled out for server-side storage, requests look as they would without message threads, the beta Messages API feature that briefly keeps a Claude conversation. Python code managing this by hand still calls `client.beta.messages.create`, passing `system` and `history + new_messages` (the saved transcript followed by the latest turn) every time. It omits the `thread` field, omits the `message-threads-2026-08-12` beta, and makes no later attempt to thread that conversation. This permanent state is the unthreaded mode, recorded as `threaded = False`.